For each tool call, a Claude Managed Agents client must choose to prompt, run, skip or fail. In the TypeScript reference loop (beta, `@anthropic-ai/sdk` 1.19.0 or later), every tool type in state `ask` gets an approval prompt, yet the client executes only `agent.custom_tool_use` calls in state `allow`. Calls at `deny` or `closed` need nothing, and a custom call with an unexpected permission produces an error without running. The state comes first from tracked confirmation and result events, and otherwise from the call's `evaluated_permission`.

```typescript
const state = states.get(call.id) ?? call.evaluated_permission;
```